"Members returning week over week" is a signal in Claude Enterprise analytics that shows whether members come back to Claude or try it once and stop. It belongs to the breadth signals, which measure whether usage is taking hold across the organization. A low value directs the admin to onboarding and expectations, starting with the question of what the first session promised.